**Q: How do I tell which of my plugins wouldn't make it into claude.ai, and should my code match on the error text?**

Read `plugin_errors` in the plugin marketplace validation report from the Claude Plugins API, available to Claude Enterprise organizations only. The array holds one entry for each plugin that a synchronization would skip entirely:

```json
{
  "error": "error",
  "error_code": "marketplace_sync_plugin_missing_manifest",
  "name": "name"
}
```

Here `name` is the plugin's name as its `marketplace.json` entry declares it, and `error` explains why it would be skipped (both show placeholders above). Don't match on that text. Branch on `error_code`, the stable identifier for the reason.